The reconnect pattern for Claude Managed Agents (open the event stream, read history with `events.list()`, dedupe by event ID) must be re-run whenever the stream throws or ends before a terminal break. A terminal break means `session.status_terminated`, or `session.status_idle` with a stop reason type other than `requires_action`. Catching exceptions isn't enough, because the server can end a quiet stream with no error.